**I'm new to Claude Code and `/context` just told me I'm "past the 200k-token compaction window". What should I do about it?**

You have two choices. In a multi-turn conversation, meaning one with earlier exchanges behind it, run `/compact`. Claude Code summarizes those earlier turns, which frees space and lets you continue the same work. If you would prefer a fresh start, run `/clear`.

A compaction window is a limit that can sit below the model's actual context window, such as the 200K boundary on 1M-context models, so your requests may still be succeeding when you see this warning. If you have set `DISABLE_COMPACT`, the warning names `/clear` in place of `/compact`.